Effort levels are reported one by one in the Claude Models API, so a program can ask about `low`, `medium`, `high` or `max` individually for a given Claude model. A settings screen written with the Anthropic Python SDK might use those flags to decide which levels to offer. They all live under `capabilities.effort`:

```python
m = client.models.retrieve("claude-opus-4-8")
if caps := m.capabilities:
    offer_medium = caps.effort.medium.supported
    offer_high = caps.effort.high.supported
    offer_max = caps.effort.max.supported
```